**Q: Will morning-plant-pulse reschedule jobs for me when it spots an exception? Also, what lands in the data problems list?**

It drafts a move but never applies it. On the Operations Command Center dashboard from Claude for Manufacturing's morning-plant-pulse skill, each exception is shown with its commitment impact, and each significant exception gets one traced reschedule move, left as a draft.

Data problems appear next, as a numbered table with its count. The table covers classes 1 to 5 and class 8 only, with two or three example rows per finding. Class 6 records are kept out of it: they follow the table under the heading "Checked, nothing wrong", one line each, and are not included in the table's count.